**Q: New to Claude Code here. I saw "Connection closed while thinking" and can't work out which category of error that is. Help?**

That one is documented under automatic retries in the Claude Code error reference at code.claude.com/docs/en/errors. Several related messages lead to the same place: `Response stalled while thinking`, `Connection lost before a response was produced`, `Connection lost while your computer was asleep` and `The model's tool call could not be parsed (retry also failed).`

Pay attention to the exact ending of the message, since near-identical texts are sorted differently. `Connection lost before a response was produced` belongs to automatic retries, while `Connection lost mid-response` is classed as a server error.